Anthropic's Zero Trust for AI agents guide separates monitoring and response, which catch threats after they emerge, from prevention, which stops them before they start. It names two preventive controls. Input validation blocks manipulation attempts at the boundary by rejecting malicious instructions before agents process them. Output controls constrain what agents can produce, limiting data leakage and harmful actions even when attackers succeed in compromising agent behavior.